**Our MCP proposal is important but running late. Will the release be pushed back so it can make it in?**

No. SEP-3398, the Model Context Protocol process proposal accepted on 2026-10-14, keeps the date fixed and lets the scope change: unfinished proposals move to a later release cycle without moving the release date. A proposal aimed at a given specification release has to be Final and merged by the soft freeze, the milestone 2.5 months before release at which review closes. If yours misses that point, the release goes ahead on schedule without it. Releases come every six months, generally on the last Tuesday of March and September, and proposal development continues year-round, so your group can keep working toward a later cycle.